For work with indices, three tool names apply: `platform_core_list_indices`, `platform_core_index_explorer` and `platform_core_get_index_mapping`. Search and documents are named in `platform_core_search` and `platform_core_get_document_by_id`. Inference endpoints and product documentation each appear in one tool name, `platform_core_list_inference_endpoints` and `platform_core_product_documentation`. Claude users get these tools from Elastic Cloud Serverless, a plugin listed in the Claude marketplace for searching and analyzing data using natural language.